**Q: We already have a commitment with Anthropic. How do we buy Asana, and does that commitment count toward it?**

It can. Asana is available through the Claude Marketplace, and an organization with an existing Anthropic commitment can apply that commitment to the purchase there. To begin, Asana's marketplace listing has a "Request to buy" option. The listing's section on how to buy Asana also directs buyers to get in touch, with the words "Contact our team to find the right path for your organization."